Back-to-back turns are the right material for finding out what broke a prompt cache on the Claude Messages API. A response `id` saved for a much later test may no longer be usable, since the hashes and token-count estimates stored under it expire after a short period. Those stored values are the fingerprint that cache diagnostics retrieves when the `id` is sent as `previous_message_id`, and its limited retention is why the two requests must be close in time.